**A webpage loads without a password**

An IT analyst at a university pastes the address of the course-scheduling agent's server into a browser and sees a webpage appear, though nobody asked who he was. He wonders whether an admin panel has been left open.

What he found is the console of a self-hosted Claude Managed Agents server, a webpage that the server itself serves. It is on by default and uses the same address and port as API requests, `127.0.0.1:8400` unless `server.addr` changes it.

Loading the page takes no credential, so anyone who can reach that address sees it. Doing anything in the console is different: a person must sign in through your identity provider. The analyst's unauthenticated page load is therefore expected. If the university has no use for the console, it can turn the console off, and the server stops serving it.